Gabriela inherited a Linux Zoom meeting project from a teammate who left. His notes say to give one library file a second name and to copy settings and libraries next to the program by hand. She would rather have the build file do it.

The CMakeLists.txt template in the Meeting SDK Linux reference of the partner-built Zoom plugin (anthropics/knowledge-work-plugins) ends with these three steps:

```cmake
execute_process(COMMAND ln -sf libmeetingsdk.so libmeetingsdk.so.1
    WORKING_DIRECTORY ${CMAKE_SOURCE_DIR}/lib/zoom_meeting_sdk
)

configure_file(${CMAKE_SOURCE_DIR}/config.txt ${CMAKE_SOURCE_DIR}/bin/config.txt COPYONLY)

file(COPY ${CMAKE_SOURCE_DIR}/lib/zoom_meeting_sdk/ DESTINATION ${CMAKE_SOURCE_DIR}/bin)
```

The first creates a symlink, a second filename that points to a file, so `libmeetingsdk.so.1` points to `libmeetingsdk.so` in `lib/zoom_meeting_sdk`. The second copies `config.txt` to `bin/`. The third copies the Zoom Meeting SDK files into `bin/`, the folder where the template also writes the executable.